**Q: We've kept "Chat and Cowork unified" switched off in most of our Claude Enterprise custom roles. That keeps those members on plain chat for good, doesn't it?**

Not if your organization has a deprecation date for the separate chat and Cowork experience. After that date, Cowork, Cowork in the cloud, and Chat and Cowork unified are no longer separate role capabilities. Any custom role member with Chat in any of their roles then has unified Claude, the experience that combines chat and Cowork, including its agentic capabilities.

This holds even if "Chat and Cowork unified" or "Code execution and file creation" was turned off in their roles. To find your date, check the email sent to your organization's admins.